Anthropic's Small Business plugin for Claude does not ask a business owner to memorize anything. The owner states the need in ordinary language, and Claude chooses the right skill from the plugin and walks them through it. The plugin's README offers three sample phrases: "I'm stressed about making payroll," "a customer is angry" and "who owes me money?"